A board-game rules helper has a Python backend and a dashboard written in another language. The dashboard team asks for whole Claude replies in a format their code can read, and they reject the first attempt, a text dump made with Python's `str()`.

JSON is what they need, and the Anthropic Python SDK produces it. The message returned by `client.messages.create()` is a Pydantic model, meaning a typed Python object, and `message.to_json()` serializes that model as JSON:

```python
import anthropic

client = anthropic.Anthropic()
message = client.messages.create(
    model="claude-opus-5-6",
    max_tokens=1024,
    messages=[{"role": "user", "content": "Suggest a tie-break rule for a tile game."}],
)
print(message.to_json())
```

The backend sends this output on to the dashboard with no custom encoder. For backend code that wants a plain Python dictionary, the matching call is `message.to_dict()`.